One question decides whether a Claude API Workload Identity Federation (WIF) rule should accept a whole Kubernetes namespace: should each service account in it map to one and the same Anthropic service account? If not, keep the exact subject, such as `system:serviceaccount:inference:inference-worker`. If so, replace the service account name with an asterisk. That trailing `*` on the rule's `subject_prefix` field produces a prefix match on the `sub` claim.

```json
"subject_prefix": "system:serviceaccount:inference:*"
```